**Q: We serve Claude to customers and just enabled EFS for our staff's org. How do I confirm it worked?**

Follow the "Check your setup" procedure in the setup guide for Enterprise Frontier Safeguards (EFS). That procedure is the verification step for an internal organization, meaning the separate organization that a company serving Claude to customers keeps for its own staff's use of Claude.

Verification comes after three steps. First, you create or link the internal organization. Second, if the Verification Portal says it copies zero data retention (ZDR) to the organization you create, you wait until Legacy ZDR is on there. Third, you set up EFS in a new workspace in that organization. Then you run through "Check your setup." EFS is in beta.